**One layout for the computer toolset's mouse calls**

Code that handles mouse calls from the Claude API's beta Messages computer toolset can expect a common layout: a `type` of `"tool_use"` (the default value), an `id` string limited to letters, digits, underscores and hyphens by the pattern `^[a-zA-Z0-9_-]+$`, the fixed `toolset_name` value `"computer"`, and an optional `caller`. What varies from action to action is the `name` value and the type of `input`. Blocks built this way include `BetaComputerLeftClickToolUseBlock`, `BetaComputerLeftMouseDownToolUseBlock`, `BetaComputerLeftMouseUpToolUseBlock`, `BetaComputerMiddleClickToolUseBlock` and `BetaComputerMouseMoveToolUseBlock`.

```
type: "tool_use"
id: string                         pattern: ^[a-zA-Z0-9_-]+$
input: BetaComputerMiddleClickInput
name: "middle_click"
toolset_name: "computer"
caller: optional BetaToolUseCaller
```